# Rewrites, rebuilds and the question of scope

Two of the build commands in Anthropic's code-modernization plugin for Claude Code produce new code in place of the old. `modernize-transform` handles a rewrite in another technology. It begins with a plan that the user approves and with tests that pin down what the old system does, continues with an idiomatic rewrite, and ends with proof in which a script compares old and new code running on identical inputs. `modernize-reimagine` handles a rebuild: a spec is mined from the existing code, an architecture is reviewed and approved, and services are then scaffolded with executable acceptance tests.

Comparing old and new on identical inputs raises the question of which inputs count. The plugin's trial on AWS CardDemo, a COBOL, CICS and JCL system being rewritten in Java one job at a time, shows why. The analysis produced 35 business rules, 8 of them critical, and a plan in five phases. The monthly interest job was then rewritten in Java 21, with 213 tests by the end.

Five independent checks followed in a row, each comparing the Java with the real COBOL program, built locally. Every one found a case the tests had overlooked: a blank field that halted the job, an account key that was not numeric, and a negative zero were among them. The fifth check added fifteen inputs with malformed records and turned up seven further differences, so the verdict was NOT PROVEN.

The plugin's README draws a conclusion from this run: a loop of checks that keep finding differences ends when a person decides which inputs are in scope. The `modernize-verify` command now takes that scope from the intent the user stated to the front-door command, `/code-modernization:modernize`, which writes it to `INTENT.md`.